An IT administrator at a logistics firm, Rafael, keeps an inventory of every add-on that staff connect to Claude. For the meeting notetaker that the dispatch team requested, he needs the exact names of the operations it exposes, starting with those that concern meetings themselves.

The Claude marketplace listing for Read AI, an AI meeting notetaker and meeting intelligence platform, names 15 tools in total. Six of them relate to meetings:

```
get_meeting_by_id
list_meetings
create_meeting_agent
search_meeting_agent
share_meeting_report
open_microphone_recorder
```

The other nine work with folders, such as `list_folders` and `create_folder`. The listing gives the tool names without parameters or descriptions, so Rafael's inventory entry can record the six meeting names exactly as spelled above, along with the total of 15.